Tracking how users feel about competing products, and comparing that sentiment from one competitor to another, was among the tasks that a small North American code intelligence company handled with Anthropic's Claude. The company used Claude to build a dashboard for the purpose. Anthropic's case study of Sourcegraph calls the result a competitor sentiment dashboard.